Building a small removal form for his IT team, Lukas has drawn boxes for the Artifact's title, its owner and a version number. He isn't sure which of these the server needs in order to find the right item.

The Claude Compliance API's Delete Code Artifact endpoint has a single path parameter, `artifact_id`. It is a string holding the Code Artifact's tagged ID, an identifier with a prefix, such as `cart_abc123`. The ID goes at the end of the URL path:

```
DELETE /v1/compliance/apps/code/artifacts/cart_abc123
```

Lukas's form therefore needs one box, for that ID. A version number has no role, because the call deletes the Artifact together with all its versions. Since the deletion is permanent and cannot be undone, a confirmation step that shows the ID back to the operator is worth adding.